**Two ways for Claude to use tools: the traditional loop and Programmatic Tool Calling**

A tool, in the Claude API, is a function that an application describes to Claude so that Claude can ask for it to be run. In traditional tool calling, the application sends the user's query and the tool definitions to `messages.create`. If Claude needs a tool, the response ends with the stop reason `tool_use`. The application then executes the requested tool, appends the output to the messages, and calls the model again. One such cycle is a round-trip through the model, and whatever the tool returned becomes part of the conversation that the model reads on the next call.

Programmatic Tool Calling (PTC) changes where the calls come from. Claude writes code, that code runs in the Code Execution environment, and the code calls the tools. A separate pass through the model for each invocation is no longer required.

Two benefits follow. The first concerns time: when a task involves multiple tool calls, PTC substantially lowers end-to-end latency, since the calls are issued from code and do not each return to the model. The second concerns tokens. Code written by Claude can discard irrelevant material before it enters the model's context window, for instance by grepping a large, noisy file for the key information. The reduction in token consumption can be dramatic.

| | Traditional tool calling | PTC |
|---|---|---|
| How a call is made | The model stops with `tool_use` and the application runs the tool | Claude's code calls the tool from the Code Execution environment |
| Model round-trips | Needed for tool invocations | Not needed for each invocation |
| Large tool output | Added to the messages | Can be filtered by code first |